`MaxConcurrentCalls` controls tool concurrency in the Anthropic Go SDK's helpers for self-hosted managed-agents sessions. By default, calls run one at a time. A higher value lets the calls of different session threads run concurrently, and a negative value removes the limit. Once it is raised, your tools must be safe to call concurrently. Tools should also honor `ctx`, because an interrupt or the 325 s limit can cancel a call.